# Forum thread: "Why can't my message thread compact and keep going?"

**Question.** My ordinary Claude Messages API calls use the threshold compaction beta with `{"type": "compact_20260112"}`, and the summary and the answer arrive in one response. The same edit on a message thread gives me a 400. What am I missing?

**Accepted answer.** Threads take that edit in a single form:

```json
{ "type": "compact_20260112", "pause_after_compaction": true }
```

You may add `trigger`, but `instructions` must be absent. Everything else is rejected with a 400 error. The form is offered on the Claude API, Claude Platform on AWS, and Claude in Microsoft Foundry.

Until input tokens reach the trigger you will notice no difference. At the trigger, the API writes the summary and stops: `stop_reason` is `"compaction"` and the response has a `compaction` block. Search the content for it, since blocks from server tools can be present as well.

**Follow-up.** Fixed, thanks. I then tried to continue from that response's `id` and got a 404.

**Reply.** That is expected. The API keeps neither the response with the `compaction` block nor the messages of the request that produced it, so the `id` points to nothing stored. A thread is also append-only, which rules out replacing its early turns with the summary. Start a new thread from the summary instead.

Two checks come first. Read the block's `content`, because `null` means no summary exists to start from. And if you use async tools, see whether a call is still running, because a thread created from the summary can't accept that call's later results.